**Limiting how long a computer keeps Cowork tasks**

Thirty days is the retention period Claude Desktop falls back to for local Cowork tasks when neither the administrator nor the member has set one. A member's own value, stored in `~/.claude/settings.json`, applies only in the absence of a managed value. IT administrators in a Claude Enterprise organization with the HIPAA configuration can match retention to their records policy by putting a day count into Claude Code's managed settings. Only whole numbers of 1 or more are valid. The key that carries this count is `cleanupPeriodDays`.